**Comparison: CRM Web App and Backend in a Zoom Phone Integration**

The phone skill in the partner-built Zoom plugin, part of Anthropic's knowledge-work-plugins repository on GitHub, gives different roles to the CRM web app and to the backend API layer that the web app connects to.

**Role and connections.** The CRM web app is the event bridge and the holder of UI state, and it gets an event stream and call controls from the Smart Embed iframe. The backend API layer connects to the Zoom Phone REST APIs (call history, call handling, contacts) and to a webhook endpoint.

**Events.** Smart Embed events include `zp-call-*` and `zp-sms-log-event`. The webhook endpoint is for `phone.*` events.

**Credentials.** Here the two sides differ sharply. The skill places the OAuth token on the server only.

**Records.** The skill's Persist stage involves live events and finished records alike. Event snapshots are saved with `callId` as their key, and after completion they are reconciled to call history or call element records.

**Handling change.** On this point one rule covers both event paths. The skill's version drift strategy asks that webhook handlers and Smart Embed handlers both accept added fields and expanded enums. Its other three practices are to normalize inbound payloads in a single adapter layer, to centralize endpoint constants by version target, and to feature-flag optional payload fields.